**Q: I assumed watchlists in Quartr's Claude plugin were read-only, so you can view them but not change them. True?**

The tool names say otherwise. Quartr's plugin page in the Claude marketplace lists seven watchlist tools, and only two of them, `list_watchlists` and `get_watchlist`, are named for viewing. The remaining five are named for changes:

```
create_watchlist
rename_watchlist
delete_watchlist
add_to_watchlist
remove_from_watchlist
```

Three of those act on a watchlist as a whole (creating, renaming and deleting it), while `add_to_watchlist` and `remove_from_watchlist` are named for changing what a watchlist contains.